The Anthropic account team is involved at two points for a company that uses Claude through a cloud platform and wants to offer zero data retention (ZDR) on Covered Models to eligible customers under Legacy ZDR. The company contacts the team before it accepts the Platform Zero Data Retention terms. It then waits for the team to confirm that ZDR is on before it moves eligible traffic. How the traffic is separated depends on which cloud platform is in use.